The Orshot connector is a Claude marketplace listing that links Claude to Orshot, a template-based generation API. Its stated purpose has three parts: automating videos, PDFs and images from templates for marketing, posting to social platforms, and tracking and growing engagement. The listing's own summary line reads: "Automate Videos, PDFs and Images from templates for marketing, post to social platforms, and track and grow engagement".